`TryPickStop` is the method to call on a `RawMessageStreamEvent` for the message stop event in the Claude API C# SDK. Its short name follows a rule that covers the type's TryPick methods: the `Message`/`Raw` prefix is dropped. A method called `TryPickMessageStop` is therefore absent, and code written with that name has to switch to `TryPickStop`. The separate `TryPickContentBlockStop` method also exists on the same type.